`max_tokens` reductions look like savings per attempt but are unreliable as a way to cut cost per solved task on the Claude API. The parameter caps response length. In Anthropic's coding runs, a tight cap cut off a large share of attempts, and few of those attempts solved the task. The capped runs spent less on each attempt and bought proportionally fewer solves, so cost per solved task did not improve. The recommended value for agentic work is 64,000, unless the target model's Effort documentation recommends another.